Does the identifier for Claude Opus 4.8 change between Google managed and Anthropic managed access to Claude Models on Google Cloud? It does not. Both use one unprefixed string, and that string also selects the model on Claude Platform on AWS, on Microsoft Foundry and on the Claude API. In all five places the model ID is `claude-opus-4-8`.